**MCP Client class and Client Session in Python**

The MCP Client class and the Client Session are the two main components of a Model Context Protocol (MCP) client written in Python in the Claude Academy course "Building with the Claude API". The Client Session is the actual connection to the MCP server and comes from the MCP Python SDK. The MCP Client class is custom code that the developer writes to make the session easier to use. In `mcp_client.py`, the class connects to the session, and the session connects to the separate MCP server.